**`e.layers` in a Claude Code `settings.read` hook**

`e.layers` is a field of the event `e` that a Claude Code mod's `settings.read` hook receives. It is an array holding one `{ source, settings }` object per source that is in use and holds settings. Entries run from lowest precedence to highest: `plugin`, `user`, `project`, `local`, `flag`, `policy`. The field needs Claude Code v2.1.304 or later, and under `claude plugin test` the array is empty.

```javascript
on('settings.read', async ($, e, next) => {
  for (const layer of e.layers) $.ui.log(layer.source)
  return next(e)
})
```